**Mid-conversation system messages: which Claude models accept them**

Mid-conversation system messages are `role: "system"` entries placed inside the `messages` of a Claude API conversation. They are accepted on certain platforms and models. On those platforms, every Claude model with preserved thinking accepts them, where preserved thinking means that changing the system prompt, tools, or an earlier message can invalidate later thinking. If an application uses a model that takes no system messages, it sends a reminder as a text block in the user message.